**Planning a migration matrix. Which Claude models and hosting platforms lack message streaming?**

None of the models lack it: Messages API streaming is available on every Claude model. The platform column is also full. Streaming is available on the Claude API, Amazon Bedrock, Claude Platform on AWS, Claude Models on Google Cloud (Anthropic managed), Claude Models on Google Cloud (Google managed) and Microsoft Foundry.

One row deserves a footnote. Amazon Bedrock's `bedrock-runtime` endpoint supports streaming for all models as well, but it does not stream plain server-sent events (SSE), the format that setting `"stream": true` on a Message normally produces. If any of your code reads raw SSE directly, flag it before moving traffic to `bedrock-runtime`.